`evaluated_permission` is a field on tool-use events in Claude Managed Agents (beta). Read it to see which tool calls the server denied or paused. It appears on three event types: `agent.tool_use`, `agent.mcp_tool_use`, and `agent.custom_tool_use`. The spelling depends on the SDK language:

```
default:    evaluated_permission
Java, PHP:  evaluatedPermission
C#, Go:     EvaluatedPermission
```

For a multiagent session, list each thread's events as well.